**Sonnet 4.6 is our production model and we send `budget_tokens`. It's "only deprecated," so it should carry over to Sonnet 5, yes?**

No. `budget_tokens`, the token budget for extended thinking in the Claude API, is deprecated on just two models: Opus 4.6 and Sonnet 4.6. On Sonnet 5 and later it is removed, and a request that includes it returns a 400. The same 400 comes back from Opus 4.7 and later, from Fable / Mythos 5/5.1/5.2, and from Claude Haiku 5.5.

The replacement is adaptive thinking, which takes no budget. Sonnet 4.6 already supports it, so you can make the change before the upgrade. In the Python SDK, pass this argument to `client.messages.create()` in place of the budgeted version:

```python
thinking={"type": "adaptive"}
```